**Do all instruction files have to go through a tool now?**

*A teammate says every instruction file must reach Claude as a `tool_result`. That seems excessive for the style guide my user picked and for the rules file only I maintain.*

Your teammate has overextended the rule. On the Claude API, placement depends on who controls the text and whether the user expects it to be followed:

- A file the user expects Claude to follow can go in a user message. The chosen style guide fits here.
- An instruction file that only you, the developer, control can go in a system message. That covers your rules file.
- A file others can edit, or stored memory, that the user would not expect Claude to trust goes only in a `tool_result` block, starting with its first version.